# Porting note: moving a streaming loop between the Python and TypeScript Claude Agent SDKs

The two Claude Agent SDKs stream the same raw Claude API events, always in the `event` field of a wrapper object, but the names around them differ.

| Concern | Python | TypeScript |
|---|---|---|
| Wrapper for stream events | `StreamEvent`, from `claude_agent_sdk.types` | `SDKPartialAssistantMessage` with `type: 'stream_event'` |
| Notice that history was compacted | `SystemMessage` with subtype `"compact_boundary"` | `SDKCompactBoundaryMessage` |

The Python loop identifies the wrapper with `isinstance` and reads the event with `.get()`:

```python
from claude_agent_sdk import query, ClaudeAgentOptions
from claude_agent_sdk.types import StreamEvent
import asyncio


async def stream_response():
    options = ClaudeAgentOptions(
        include_partial_messages=True,
        allowed_tools=["Bash", "Read"],
    )
    async for message in query(prompt="List the files in my project", options=options):
        if isinstance(message, StreamEvent):
            event = message.event
            if event.get("type") == "content_block_delta":
                delta = event.get("delta", {})
                if delta.get("type") == "text_delta":
                    print(delta.get("text", ""), end="", flush=True)


asyncio.run(stream_response())
```

The TypeScript version tests `message.type` and uses property access:

```typescript
import { query } from "@anthropic-ai/claude-agent-sdk";

for await (const message of query({
  prompt: "List the files in my project",
  options: { includePartialMessages: true, allowedTools: ["Bash", "Read"] }
})) {
  if (message.type === "stream_event") {
    const event = message.event;
    if (event.type === "content_block_delta") {
      if (event.delta.type === "text_delta") {
        process.stdout.write(event.delta.text);
      }
    }
  }
}
```

Option names switch from snake_case (`include_partial_messages`, `allowed_tools`) to camelCase (`includePartialMessages`, `allowedTools`), and TypeScript passes `prompt` and `options` inside a single object.

One field does not carry over to Python. Under certain conditions, Claude Code puts `user_message_uuid` on a turn's first non-ping stream event, and sets it again when the message being answered changes. Python's `StreamEvent` doesn't expose it, so logic that relies on that field of a stream event can't be ported as written.